An internal admin tool written in Go has to let Tomasz inspect, change or remove one of the places his organization registered for telemetry. He already has its ID saved.

In Anthropic's Go SDK, three methods on `client.Organization.TelemetryDestinations` work on a single telemetry destination at /v1/organizations/telemetry_destinations/{destination_id}. `Get` sends GET and `Delete` sends DELETE, and both need only the context and the ID, with no params struct. `Update` sends POST and adds an `anthropic.OrganizationTelemetryDestinationUpdateParams` body.

```go
dest, err := client.Organization.TelemetryDestinations.Get(ctx, destinationID)
dest, err = client.Organization.TelemetryDestinations.Update(ctx, destinationID, body)
deleted, err := client.Organization.TelemetryDestinations.Delete(ctx, destinationID)
```

`Get` and `Update` each return `*anthropic.TelemetryDestination`, so Tomasz can reuse one variable for them. `Delete` returns a different type, `*anthropic.DeletedTelemetryDestination`, which needs its own variable.